**Posting Claude Code review findings to a GitLab merge request**

A team on GitLab that wanted Claude Code's review findings written onto a merge request used to be told the target was unsupported. That ended on September 1, 2026, with version 2.1.257, which delivered the findings through `glab mr note`. The slash command and flag that gained this ability were:

```
/code-review --comment
```